**Q: If the morning pulse can run on a schedule, I can schedule the other Claude for Manufacturing chains the same way, can't I?**

No. Morning-plant-pulse is the only scheduled chain in Claude for Manufacturing, and it is also the only one with no approval gate. The skill treats these as the same fact: it reads data, produces a page and writes to no system of record. The dashboard it publishes lives in the user's own Claude artifact store, which is not a system of record either. The skill says that this is precisely why it is safe to run unattended, and why no other chain in the build should ever be scheduled.